S3, GCS and HCP Terraform are example homes for the state of a project that uses the Anthropic Terraform provider. S3 is paired with a KMS key and least-privilege IAM, and GCS with a customer-managed key. Whichever remote backend you choose, it should be encrypted, versioned, access-logged and access-controlled, and it should support locking. Read access belongs only to the pipeline that applies the configuration.